**Walkthrough: one tool call on a Claude API message thread, in Python**

A message thread (beta) lets the Claude API hold a conversation for a short time, so later requests carry only new messages. No special client is required: cURL, the CLI and an ordinary SDK call can all set the `thread` field. This walkthrough uses the Python SDK's `client.beta.messages.create(...)` for a weather assistant. `tools` holds the application's tool definitions, and `tool_results` holds the `tool_result` blocks it builds after running the tool.

```python
first = client.beta.messages.create(
    model="claude-opus-5-6",
    max_tokens=1024,
    system="You answer weather questions.",
    tools=tools,
    messages=[{"role": "user", "content": "Will it rain in Lisbon tomorrow?"}],
    thread={"type": "create"},
    betas=["message-threads-2026-08-12"],
)

# first contains a tool_use block; run the tool and build tool_results
second = client.beta.messages.create(
    model="claude-opus-5-6",
    max_tokens=1024,
    messages=[{"role": "user", "content": tool_results}],
    thread={"type": "continue", "previous_message_id": first.id},
    betas=["message-threads-2026-08-12"],
)
```

The opening call carries the system prompt, the tools and every message so far. The follow-up repeats the same `model` and the same `betas`, names `first.id` as its predecessor, and holds a single `user` message that answers the `tool_use`.

Developers used to resending history often want to put Claude's `tool_use` reply in front of the results. On a thread that is a mistake. The API stored that reply under `first.id`, and a continue request that begins with the previous response returns an error.

The same care applies to the Lisbon question. The API makes no comparison between incoming messages and the ones it has stored, so it removes no repeats. Sending the question again could place it in the conversation twice, or it could make the request fail with an error. Only what was added after `first` belongs in the second `messages` list, and the third request continues from `second.id`.